Recording a viability of 95.2% in the Allotrope Simple Model (ASM) takes three pieces of information: what the quantity is called, its number with a unit, and how it was computed. In the example from the Bio-Research plugin's instrument-data-to-allotrope skill, the name "viability" goes in `calculated-data-name`, and the formula "viable cells / total cells * 100" goes in `calculation-description`. The number sits in an object with `value` and `unit` keys:

```json
"calculated-result": {"value": 95.2, "unit": "%"}
```

Together these three fields form the example calculated data document in the skill's field classification guide.